To show activity for three product-launch projects, a cosmetics brand's developer downloads every Claude Enterprise cloud session and discards most of them. The Compliance API can narrow the list on the server with `project_ids[]`.

```bash
curl --fail-with-body -sS -G \
  "https://api.anthropic.com/v1/compliance/apps/sessions/remote" \
  -H "x-api-key: $ANTHROPIC_COMPLIANCE_ACCESS_KEY" \
  -H "anthropic-version: 2026-10-21" \
  --data-urlencode "organization_ids[]=91012d09-e48b-438e-a489-1bebfd8fa6f9" \
  --data-urlencode "project_ids[]=chan_01Hq7ZkXw3Tn5vB8mRc2LdPy"
```

A request that violates any of these rules gets a 400:

- It passes 1–10 `project_ids[]` values.
- Each ID belongs to a project in the new projects experience, where `is_coordinated` is `true`. List projects supplies the IDs.
- Together, the projects hold no more than 5,000 sessions.
- It covers exactly one organization. When the key can read several, the project's `organization_uuid` must be the only `organization_ids[]` value.
- It doesn't include `user_ids[]`.

The Compliance Access Key needs the `read:compliance_user_data` scope.